Noor freelances as a web developer, and her sign-up and sign-in tests only prove that things work when users do everything right. A client asks what happens when someone mistypes an address or comes back with a stale session, and she wants a checklist of bad cases.

The sample authentication test suite in Anthropic's guide "Scaling agentic coding across your organization", written by Claude Code in the guide's test-driven development example, covers success paths and failure paths. At registration it includes a duplicate email (`test_register_user_duplicate_email`), an invalid email format (`test_register_invalid_email_format`) and a weak password (`test_register_weak_password`). At login it tries an unknown email (`test_login_invalid_credentials`) and a wrong password (`test_login_wrong_password`). For tokens it checks an expired JWT (`test_verify_expired_token`). These sit beside passing cases such as `test_register_user_success`, `test_login_success` and `test_verify_valid_token`. Noor can compare her suite with those six failure cases.